Speed and spend matter as much as answer quality for a voice-ordering kiosk, so its developer wants the eval report to show them next to the grades. He wonders whether he has to declare each runtime column himself.

In Claude's hillclimb eval report, runtime values are described by `PerfField` entries in the optional `perf_fields` array of the hillclimb/v2 `state.json`. Each has the shape `{ id: string, label?: string, unit?: string }`. When `perf_fields` is absent, the renderer that builds `report.html` falls back to six defaults: `cost_usd`, `in_tokens`, `out_tokens`, `web_searches`, `tool_calls` and `latency_s`. Cost and latency are therefore covered with no configuration.

To surface a chosen set with friendlier names, he lists it:

```json
"perf_fields": [
  { "id": "latency_s", "label": "Latency", "unit": "s" },
  { "id": "cost_usd", "label": "Cost", "unit": "USD" }
]
```